A design agency's internal tool turns a screenshot of a page mockup into frontend code. Its prompt carries a long set of crutches written for earlier models, including an instruction to describe every region of the image in words before writing any markup.

Claude Opus 5 fits this product because it is strong on UI and frontend visual replication. It is also strong at understanding charts, documents and diagrams, which helps when a mockup includes a graph or a flow drawing.

The crutches deserve a second look after the upgrade. Prompt-side vision workarounds tuned for prior models might no longer be needed on Claude Opus 5, so each should be re-validated. The developer can run the same mockups with and without the describe-first instruction, compare the generated pages, and drop the workaround if the results show it adds nothing.